`ant --version` shows whether the installed `ant` CLI can run the `ant apply` setup flow for Claude Managed Agents, which requires 2.18.0 or later.

```sh
ant --version
```

Authentication depends on the platform. On Claude Platform on AWS, the user sets `AWS_REGION` and `ANTHROPIC_AWS_WORKSPACE_ID`, and these take the place of `ant auth login`. On Claude Models on Google Cloud (Anthropic managed), the latest `ant` should be installed, and that platform's own CLI setup is followed in place of `ant auth login`.